**API**, the page under **Organization settings** in claude.ai, holds the **Keys** section for Compliance Access Keys, the Claude Enterprise credentials for the Compliance API. If the page is not visible, or the compliance scopes are unavailable while you create a key, there are two possible causes. Your role cannot create these keys (the primary owner or an organization owner can), or the Compliance API has not been enabled for the organization.